Error `-32601` (Method Not Found) is the required answer when a Model Context Protocol (MCP) client, working under protocol version `2026-06-30` with the `io.modelcontextprotocol/tasks` extension, calls one particular method carried over from the experimental `2025-11-25` tasks feature. The Tasks extension dropped that method, so SEP-2663, created on 2026-04-27, says callers MUST get this error code back. The removed method is `tasks/result`, which remains part of the legacy flow only.